**Q: I keep seeing people mention "routines" in Claude Code. When did those show up, and are they a finished feature?**

Anthropic announced routines in Claude Code on April 14, 2026, and released them as a research preview. A routine is a Claude Code automation that you configure once, with a prompt, a repo and connectors, and that then runs on a schedule, from an API call, or in response to an event. Anthropic's announcement, "Introducing routines in Claude Code," described them as repeatable routines that work your backlog, review your pull requests (PRs) and respond to events in the cloud. The research preview label reflects their status on that launch date.